Go-to-definition, find references, and error checking are among the code intelligence features that Claude Code can get for TypeScript and JavaScript code through a language server plugin. Anthropic keeps that plugin in its GitHub repository `claude-plugins-official`, under the `plugins` directory, where its README sits at `plugins/typescript-lsp/README.md`. The plugin that covers these two languages is named typescript-lsp.